# Self-check quiz: Sign in with Claude

Each item concerns a back end that signs users in with Claude, a Beta Service whose endpoints, parameters and behavior can change.

**1. A job queue picks up this callback ten minutes after it arrived. Will the exchange work?**

```text
https://app.example.com/claude/callback?code=AUTH_CODE&iss=https%3A%2F%2Fidentity.anthropic.com%2Fusers&state=RANDOM_STATE
```

No. The `code` lasts 5 minutes and is single-use. Send it to the token endpoint as soon as the callback passes its checks.

**2. The redirect came from `auth.claude.com`. Is that the expected `iss`?**

It isn't. The issuer is `https://identity.anthropic.com/users`. The callback's URL-decoded `iss` must equal that string exactly, and the ID token's `iss` claim must too.

**3. Put the Python handler's checks in order.**

`state`, `iss`, `error`, and only then the code. Here `params` is the callback's query and `stored` comes from this browser's session:

```python
if not secrets.compare_digest(
    params.get("state", "").encode(), stored["state"].encode()
):
    raise ValueError("state does not match")
if params.get("iss") != "https://identity.anthropic.com/users":
    raise ValueError("iss does not match")
if "error" in params:
    raise PermissionError(params["error"])
code = params["code"]
```

**4. A callback has `error=access_denied`, an `error_description`, `iss` and `state`, but no `code`. Did the user decline?**

Possibly. A declined request looks like this, but `access_denied` is also returned when the user can't approve the request. Stop, and say only that the sign-in didn't complete.

**5. The discovery document lists signing algorithms. Which should the JWT library accept for the ID token?**

Just the one that the app uses, which is ES256 unless the app was switched to RS256. The same document's `jwks_uri` points to Anthropic's public keys, which the library needs to verify the signature.